"Using Claude for your small business" is a Claude Academy walkthrough of three workflows from the Small Business plugin. The workflows are plan payroll, close the month, and get a Monday brief. For each one, the resource shows what Claude does at every step. It is one of three starting resources in the "Claude for small business" collection.